**Troubleshooting: Claude Code says "Remote Control disconnected" and asks for /login**

*Symptom.* During a Remote Control session, the Claude Code transcript shows a line starting with `Remote Control disconnected`, followed by a cause and an instruction that includes `/login`.

*Background.* The Remote Control connection uses a short-lived credential that Claude Code renews with your saved claude.ai login token. Each cause below describes a problem with that token.

| Cause in the message | Meaning |
| :- | :- |
| `Claude.ai login expired` | claude.ai no longer accepts the saved token, because it expired or was revoked. |
| `Claude.ai login was rejected` | This has the same meaning: the token expired or was revoked. |
| `OAuth token unavailable` | No token was saved when the connection's credential came due for renewal. |
| `OAuth token refresh failed` | claude.ai rejected the token during a reconnect, and refreshing it yielded no new one. The message also appears if the login service is still not answering when the connection's credential expires. |
| `JWT refresh failed: no OAuth token` | Claude Code found no saved token to renew with. |
| `Signed out of Claude` | You signed out on this machine, for example with `/logout` in another terminal, so no saved login is left. |

*Fix.* Run `/login` and sign in again, then run `/remote-control` to reconnect the session.

*Exception.* When the line ends with `run /login to restore Remote Control`, skip `/remote-control`, because Claude Code reconnects by itself after you sign in. The ending matters more than the cause, since `Claude.ai login expired` comes in both forms:

```text
Remote Control disconnected — Claude.ai login expired — run /login to restore Remote Control
Remote Control disconnected — Claude.ai login expired — run /login, then /remote-control
```